While documenting a Rust service, you may want to record which Claude API version its calls run against. If the service uses Anthropic's beta Rust SDK (the `anthropic` crate), the answer comes from the SDK, which sends an API version with its requests. For the SDK version covered on this page, write down `2026-10-21`. Note the crate version next to it, since that date is stated for this particular version of the SDK.